**Release checklist for a Python service that uses the Managed Agents session tool runner**

The session tool runner, part of the Anthropic Python SDK for Claude Managed Agents, executes a session's allowed custom tool calls and sends their results. Check a service against this reference shape before shipping.

```python
import asyncio
from anthropic import AsyncAnthropic, beta_async_tool

@beta_async_tool
async def run_tests(test_path: str) -> str:
    return await asyncio.to_thread(run_suite, test_path)  # run_suite: your blocking code

async def main() -> None:
    client = AsyncAnthropic()
    runner = client.beta.sessions.events.tool_runner(session.id, tools=[run_tests], max_idle=None)
    async with asyncio.TaskGroup() as group:
        running = group.create_task(runner.until_done())
        await follow_session(client)  # your own event loop
        running.cancel()
```

- [ ] **SDK version.** The latest release is installed. With an older runner, a denied custom tool call can still be run.
- [ ] **Interpreter.** Python is 3.11 or newer, which `asyncio.TaskGroup` needs.
- [ ] **Client.** The runner comes from `AsyncAnthropic`, through `beta.sessions.events.tool_runner`, with the session ID and the `tools` list, and is driven by `until_done()`.
- [ ] **Tool functions.** Each one is `async`, carries `@beta_async_tool`, and has the same name as the custom tool on the agent.
- [ ] **No blocking.** Async tools and the function that approves paused calls pass blocking work to `asyncio.to_thread`.
- [ ] **Task order.** The runner task starts, the service's event loop is awaited, and then `running.cancel()` is called.
- [ ] **Event loop.** `follow_session` sends the `user.message` and keeps reconnecting until the turn is over, since the runner stops when that function returns.